Reading a single subagent's events in Claude Managed Agents (beta) takes two things: the right URL and the right header. Forget the managed-agents beta header and the server responds 404 even when the URL is perfect, because the thread endpoints sit behind that beta gate and are absent without it. With the header in place, address the subagent's thread by session ID `{sid}` and thread ID `{tid}`. The endpoint that streams it is `GET /v1/sessions/{sid}/threads/{tid}/stream`.